**Q: So the public reference panel in Binder Gauntlet's back-tests gives me comparison values for every item of the skill's developability profile?**

Only for some of them. Part B of the `binder-gauntlet` skill, its "developability profile", has numbered items, and the reference panel in binder-gauntlet/backtests.md (Anthropic's anthropics/life-sciences repository) covers these:

- B1, liabilities with exposure and interface membership
- B2, charge
- B3, hydrophobic surface by face
- the heuristic half of B4
- the A280 (absorbance at 280 nm) and host notes of B8

Items B5–B7 and B9 are left out, because they need tools that the back-tests page does not assume you have. B4 and B8 are covered only in part.